Your own summary can stand in for the one that threshold compaction (beta, `compact_20260112` edit) failed to write on a Claude API message thread, which shows up as a `compaction` block with `null` content. The exception is an async tool call that is still running. A thread started from your text doesn't contain that call, so results that arrive later have no call to answer. Two alternatives preserve the call: resend the same request, or send the full conversation without `thread`.